An edited secret that Terraform doesn't notice is expected behavior for vault credentials in the beta Anthropic Terraform provider. Changes to write-only values are undetectable to Terraform, and secrets never come back from the API. If you updated a write-only argument such as `secret_value_wo` on an `anthropic_beta_vault_credential` and the new value wasn't sent, check whether you also changed the matching version argument, the one whose name ends in `_wo_version`.